**I maintain an integration on the legacy Zoom Contact Center reports and keep mixing up `listQueueAgentsMetrics` and `listQueueAgentMetric`. Which is which, and what else sits beside them?**

The difference shows in the path. `listQueueAgentsMetrics` lists historical agent reports by queue and takes no queue ID in its path. `listQueueAgentMetric` lists a queue's agents reports and includes `{queueId}`.

The partner-built Zoom plugin's Contact Center reference (`anthropics/knowledge-work-plugins`) lists four historical legacy reports, all GET endpoints under `/contact_center/analytics/historical/`:

```
GET /contact_center/analytics/historical/details/metrics
GET /contact_center/analytics/historical/queues/metrics
GET /contact_center/analytics/historical/queues/agents/metrics
GET /contact_center/analytics/historical/queues/{queueId}/agents/metrics
```

In that order, the operation IDs are `listHistoricalDetailMetric` (detail reports), `listHistoricalQueueMetric` (queue reports), `listQueueAgentsMetrics` and `listQueueAgentMetric`.